A bakery owner gave long answers to an Anthropic research survey in December 2026. Later he wondered whether his own sentences could show up in something Anthropic releases, or whether only overall trends would appear.

He had used Anthropic Interviewer, the research survey tool on consumer products such as Claude Free, Pro and Max. For sessions completed on or after September 29, 2026, two kinds of publication are possible. Anthropic may publish and share research summaries that are aggregated or de-identified. Anthropic may also publish and share an individual participant's responses in de-identified form, consistent with the choices that person makes during the session, where applicable. His answers could feed a summary, and his de-identified responses could also appear, in line with any applicable choices he made while being interviewed.